**Copy tools**, in Claude Desktop 20.10192.0 or later, brings a managed MCP server's tools into the Enterprise Admin Console for Claude Desktop on 3P:

1. Save the server's entry in the console, restart Claude Desktop, and sign in to the server if required.
2. Open the server's page under **Plugins** in Claude Desktop and click **Copy tools**.
3. On the console's **Connectors** page under **Desktop 3P**, open the entry and paste into the box under **Tool permissions**.
4. Pick a rule for each tool or group, then click **Save changes**.

The list reflects the moment of copying, so copy again after the server's tools change.